Before proposing the Claude apps gateway to her team, Noor wants to try it on her laptop. The config demands a database, and the ticket to get one provisioned would take a week.

She doesn't have to wait. The gateway's required `store` block needs a PostgreSQL database for device grants and rate-limit counters, and for local development that can be a throwaway Postgres container:

```bash
docker run --rm -p 127.0.0.1:5432:5432 -e POSTGRES_HOST_AUTH_METHOD=trust postgres
```

The command publishes port `5432` on `127.0.0.1`. Noor points `postgres_url` in the `store` block of `gateway.yaml` at that container with a `postgres://` or `postgresql://` URL, then starts the gateway with `claude gateway --config /path/to/gateway.yaml`. The gateway runs its own schema migrations at boot, so she creates no tables herself. This container is meant for local development only, and her shared deployment will need a different database.